**One of my clients isn't sure how much in gains she wants to realize this time around, and I'd like to show her a few options side by side. Can the 55ip connector in Claude handle more than one scenario?**

It can. The J.P. Morgan Asset Management (55ip) listing in the Claude marketplace names comparing different tax-budget scenarios as one of the connector's suggested uses. An advisor reviews multiple potential scenarios to understand how different estimated realized capital-gain levels could affect a proposed portfolio transition, which is the move of the client's existing holdings into a new strategy. The gain levels in these scenarios are estimates, and the scenarios show how the transition could be affected. The capability is for existing 55ip clients only.